**Cleaning up after a Claude Enterprise group audit**

An audit often ends with a list of people who should no longer be in a group. How you remove them depends on where the group came from. If your identity provider provisioned it (a `scim` group), edit the membership in the identity provider. For any other Claude Enterprise group, send one Admin API request per person, filling in the group's ID and the user's ID. The call is `DELETE /v1/organizations/rbac_groups/{rbac_group_id}/members/{user_id}`, and it falls under the `write:rbac_groups` scope.